`client.messages.create` in the Anthropic Python SDK pre-warms the Claude prompt cache when called with `max_tokens=0`, a `system` block carrying `cache_control`, and a placeholder user message. Pre-warming stores the system prompt before real users arrive. The returned message has `stop_reason` `"max_tokens"` and an empty `content` list.

```python
client = anthropic.Anthropic()

prewarm = client.messages.create(
    model="claude-opus-5-6",
    max_tokens=0,
    system=[
        {
            "type": "text",
            "text": "You are an expert software engineer with deep knowledge of distributed systems...",
            "cache_control": {"type": "ephemeral"},
        }
    ],
    messages=[{"role": "user", "content": "warmup"}],
)
print(prewarm.stop_reason)  # "max_tokens"
print(prewarm.content)  # []
```